Every evening, an accounting assistant at a veterinary clinic group copies the day's invoices from one application into another by hand. He would like the transfer to run by itself each night, and he wants to know what happens when a record fails along the way.

On the Celigo platform this job is a flow. Celigo flows are pipelines that move data from source systems to destination systems, either on a schedule or in response to events. The Celigo plugin for Claude has a skill named `building-flows` for building them. Its topics include scheduling, chaining, and error management. Scheduling addresses his nightly run, error management addresses failed records, and chaining is relevant if one flow needs to be linked to another. An event-driven flow is the alternative if he later wants invoices moved as they appear.